The task list for an HVAC repair company's Claude dispatch assistant has an item reading "create Anthropic's IAM roles," and two engineers disagree about whether it involves any work.

It depends on how they built the bucket. Customer-owned storage on Amazon S3, part of Enterprise Frontier Safeguards (EFS, in beta), offers three options in the **Create in AWS** step of the Claude Console's **Connect storage** dialog:

- **CloudFormation:** the deployed stack already made every role, so nothing remains to run.
- **Terraform:** the apply already made every role, so nothing remains to run.
- **Your own tooling:** the roles are built by hand.

Only the third path needs the task. The **Your own tooling** option lists role ARNs, and the engineers create one role for each ARN, giving it exactly the name that the ARN contains.